House style at a sports-statistics publisher favors short, informal write-ups, and an analyst wonders how far she can bend a Claude API cost review to match it.

The cost-optimization report skeleton fixes two things and leaves the rest flexible. The first is the section order:

1. Scope, quality bar, baseline, platform, pages fetched with dates
2. Token profile
3. Ranked shortlist
4. Proposed changes
5. Levers skipped
6. Next step or approvals needed

The second is the shortlist table's columns: `Lever | Type (free win / tradeoff) | Savings ceiling | Data source (measured / usage logs / code estimate)`.

Her closing section tells the reader what happens now. It holds a measurement budget ask, an eval prerequisite, or the statement "no changes recommended".